Late February 2027 is when a Claude Corps Cohort 2 fellow is due to start at the host organization, on a timeline that opens with intake in October and also includes Basecamp. These dates come from a webinar for organizations that applied to host fellows, in which Anthropic, CodePath and Social Finance walk through the schedule. It is called "Claude Corps Cohort 2: How to Become a Host Organization".